**Native OpenTelemetry tracing in the Anthropic Go SDK**

Native support for OpenTelemetry tracing was added to the Anthropic Go SDK client in version 1.81.0, released on 2026-10-14. The behavior depends on one condition: the app registers a global tracer provider. In that case, the SDK creates spans with that provider after the upgrade, and those spans are exported with the rest of the app's traces. Requests also get trace context headers from the global propagator.